You applied a new Secret name to a Helm-deployed Claude Enterprise MCP tunnel, and the replacement pods never connected to Anthropic. The way back has three parts. Leave the previous connect token in place without having it revoked, restore the previous Secret name in `tunnel.connectTokenSecret`, and apply the values again. The pod status that reports a connection to Anthropic is Ready, so this recovery applies whenever new pods don't reach Ready.